**Q: My understanding is that the Affinity plugin for Claude is only for looking things up. Is that right?**

No, search is one of three uses that the Affinity listing in the Claude marketplace describes. Users can search contacts, companies and deals. They can prepare for meetings using their actual notes and interaction history. They can also update records as deals progress. The plugin's tool list reflects this mix: alongside the tools whose names begin with `get_`, such as `get_company_info` and `get_notes`, it includes `create_list_entry`, `create_note` and `create_reminder`.